**How should I model a field the source text might not mention?**

*New here. I extract job postings with Claude structured outputs, and many omit the salary. My instinct is to leave `salary` out of `required`.*

The recommended practice on any model goes the other way: keep every property required, and allow `null` where the input may lack the value. This avoids losing values.

```json
{
  "type": "object",
  "properties": {
    "role": { "type": "string" },
    "salary": { "type": ["string", "null"] }
  },
  "required": ["role", "salary"],
  "additionalProperties": false
}
```

Use the type list shown here, because OpenAPI's `nullable` keyword returns a 400 error. One caveat applies on Claude 5.5 and earlier models: every property that allows `null` counts toward the limit on union types, so keep track of how many you add there.